What actually shipped is recorded in source control and tickets, and for that reason Anthropic recommends correlating GitHub or GitLab and the ticket tracker with Claude Code telemetry. Telemetry alone reports pull requests at the point Claude Code creates them and does not say which ones merged. Alongside that PR count, Claude Code's OpenTelemetry metrics support tracking or deriving PRs per user, cost per unit of output, commits created, lines of code modified and code suggestion accept rate.